`SDK/bin/` is the folder for DLLs in the project layout that the Zoom plugin's build errors guide expects for the Zoom Video SDK for Windows. It holds `sdk.dll` along with many other DLLs, and these files are to be copied to the build's output directory. The guide, part of the partner-built Zoom plugin in anthropics/knowledge-work-plugins, gives a Visual Studio post-build event for the copy:

```cmd
xcopy /Y /D "$(SolutionDir)SDK\bin\*.*" "$(OutDir)"
```